**I thought plugin skills in Claude Cowork were fixed, take-it-or-leave-it. I've spent a session correcting a postmortem draft and hate to lose that work. Is it gone?**

Plugin skills aren't fixed. Each one is a starting point that you can customize with your own practices and expertise. You can also save what you've done as a skill of your own. Either route is a request to Claude, such as:

```
Make what we've done in this task so far into a skill, or edit the /incident-response skill with my feedback.
```

Here `/incident-response` is the Engineering plugin's skill for triage, communication, and postmortems. A few minutes of conversation is enough, and the skill runs with your standards from then on.